**Lab exercise: count the Claude models that a C# client can list**

The task is a console program, written with the Anthropic C# SDK, that counts all entries from the Claude API's model list and prints the total through a small `record`.

*Setup.* Create the project with `dotnet new console` and install the SDK with `dotnet add package Anthropic`. You now have a `.csproj` that references the package. Put the solution in `Program.cs` and execute it with `dotnet run`.

*Solution.*

```csharp
using Anthropic;

AnthropicClient client = new();

var page = await client.Models.List();
var count = 0;
await foreach (var m in page.Paginate())
{
    count++;
}

Console.WriteLine(new ModelTally(count));

record ModelTally(int Count);
```

*Experiments.* Make each change separately, see what happens, and then undo it.

1. Move `record ModelTally` above the line that creates the client. The compiler reports CS8803, because top-level statements (code outside any type) must precede type declarations. Records, classes and structs belong at the end of the file.
2. Write `await foreach (var m in client.Models.List())`. This fails, since `List()` returns a `Task<ModelListPage>`, which cannot be enumerated asynchronously until it has been awaited into a page.
3. Swap the loop for `foreach (var m in page.Items)`. The program compiles, but it counts one page only. `Paginate()` is the member that reaches every page.
4. Delete `<ImplicitUsings>enable</ImplicitUsings>` from the `.csproj`. The console template enables that setting, and Anthropic's C# samples assume it. Without it, add the `using System...;` lines that the code needs: `System` for `Console` here, and in other programs `System.Linq`, `System.Collections.Generic`, `System.Threading.Tasks` or `System.IO`.